`onFailure: "block"` is an option for hook callbacks in the Agent SDK. It was added in Claude Code 2.1.317, released on November 3, 2026. The option decides what happens when the callback itself fails: with it set, the failure blocks the action instead of letting the action run.

```
onFailure: "block"
```